Kwame handles budgeting for a small game studio and wants one running total of what a long agent conversation has consumed, rather than adding it up turn by turn.

The Claude Managed Agents beta Sessions API provides `BetaManagedAgentsSessionUsage`, the cumulative token usage for a session across all turns. Every field is optional. `input_tokens` and `output_tokens` give total input consumed and output generated. `cache_read_input_tokens` is the total number of tokens read from prompt cache, and `cache_creation` gives the tokens used to create prompt cache entries, broken down by cache TTL (lifetime). The object also has `active_seconds`, `list_cost` and `server_tool_use`.

Since any field can be missing, Kwame's report checks for each one before using it. A separate type, `BetaManagedAgentsSessionStats`, holds a session's timing statistics.